**I'm reviewing the IAM policy for Claude Code on Amazon Bedrock. Invoking models makes sense, but why does a coding tool need `bedrock:GetInferenceProfile`?**

Claude Code uses that permission to find out which model sits behind an application inference profile. When you point Claude Code at an application inference profile ARN, `bedrock:GetInferenceProfile` lets it resolve the ARN to the backing foundation model. Knowing the model, Claude Code can pick the correct request shape for it.

The permission isn't strictly required for requests to succeed. Without it, Claude Code retries once with the alternate request shape, which costs an extra round-trip for each new model. Granting the action avoids that retry.